**Resuming a Claude Tag task after "I hit API rate limits"**

Hannah, an accountant, asked Claude in Slack to organize notes for month-end close. Partway through, the thread shows:

> I hit API rate limits. I'll retry automatically in about 2 minutes — no need to do anything. Mention me to retry sooner.

In Claude Tag, the Slack app she mentions as `@Claude`, this means the Claude API rate-limited her organization's traffic partway through the turn. Her work isn't lost. She can wait for the automatic retry, or wait a moment and mention `@Claude` in the same thread. Either way, Claude picks up where it stopped.

If the retries run out, the wording changes to "I hit API rate limits and stopped after retrying. Wait a moment, then mention me to continue." At that point Hannah pauses briefly and then mentions Claude in that thread.